To turn a company's Excel financial model into written analysis and Word tables, Anthropic's initiating-coverage skill pairs two tools: the XLSX skill reads the workbook produced in Task 2, and the DOCX skill builds tables from what was read. The text around those tables must be newly written interpretation of the numbers. This work fills pages 18-30 of the report under the heading Financial Analysis (Section 3), and it is Phase C of Task 5, Report Assembly, in the equity-research vertical plugin of the anthropics/financial-services repository.